**Q: An agent used up its retries in my Claude Code workflow, yet the run finished. Last week a similar failure ended the whole thing. Why the inconsistency?**

It comes down to how the script called the agent. In a dynamic workflow, an `agent()` call fails once its five restarts are used and the sixth attempt stalls too. If the call was made inside `parallel()` or `pipeline()`, the run carries on and `null` takes the place of that agent's result. If the script awaited the call directly, the run ends with the error. Either way, you try again by asking Claude to relaunch the workflow.